The head of a content department notices that her staff spend much of the week on routine admin, and that nothing moves once they log off. Chloe Tambe, Director of AI Transformation at HubSpot, described a similar load on HubSpot's Marketing team, which has hundreds of marketers with very different jobs. Tambe said the automation in Claude Cowork is what appeals to that team. Her reason is that Cowork can schedule and run tasks even when people are offline, which takes busywork off their plates "so they can focus on actually being marketers." She also described the change as getting a thought partner that works alongside the team, not just on demand, and called that a meaningful shift.